**Should the retained part of my history open with a user message or with Claude's reply? Thinking blocks are in play.**

Opening with the `user` message that follows an assistant reply is a sound choice. In keep-tail compaction (Messages API beta `compact-2026-09-04`, select models), you summarize the older messages and keep the rest verbatim. If you send thinking blocks back on a model with preserved thinking, one condition for kept thinking limits the cut position, and a cut between a reply and the next `user` message meets it.

In Python, with turns of one user message plus one reply:

```python
KEEP_TURNS = 3
split = -2 * KEEP_TURNS
older, recent = history[:split], history[split:]
```

Here `older` ends on a reply and `recent` begins with the user. That settles position only; the tail's thinking also depends on the remaining conditions holding.